**Polly in Claude: what the plugin is for**

Polly is a plugin in the Claude marketplace, listed at claude.com/marketplace/plugins/polly. A plugin adds capabilities to Claude, and this one concerns team engagement and participation, meaning the ways a group is asked for its opinions, updates and questions. The listing's headline states the purpose in one line: "Create polls, surveys, standups, Q&A, and more without leaving Claude". Its description says that Polly brings these workflows directly into Claude.

The listing describes the work in two halves. In the first, a user sets up something for the team to take part in, which might be a poll, a survey, a recurring standup, a live Q&A, a team check-in or another interactive experience. In the second, the user retrieves the results and analyzes them. According to the listing, both halves happen without switching between tools, so the person who asks the team a question can also study the answers in Claude.

Three of the listed capabilities describe the kinds of activity that Polly covers:

- **Creating.** Polls, surveys, quizzes and team check-ins can be made with the plugin.
- **Running.** Recurring standups and pulse workflows are supported, so the plugin's scope includes activities that repeat.
- **Supporting participation.** The plugin supports Q&A and interactive team participation.

Quizzes and pulse workflows appear in the capability list, while the short description names live Q&A and recurring standups among its examples. Read together, the two show a plugin that spans individual polls, repeating routines and live sessions.